When a second engineer picks up a Claude API project after a cost review, they need to know why a technique was rejected, or they will argue it over again. For that reason the review writes down every deliberately skipped lever (a cost-cutting technique) with its rationale, covering those unavailable on the project's platform too. Alongside the skips sit the scope, quality bar and baseline, the token profile, and the selected levers with their measured expectations. In the `/claude-api cost-optimize` workflow, this record is called the cost profile and plan.